A developer used to choosing a `budget_tokens` number by hand learned extended thinking, the manual mode of earlier Claude models. On Claude Sonnet 5.6 the question of how much to think is settled by the model, and thinking stays on at all times. What the developer supplies is a steer on depth through effort, a parameter that the Claude API defaults to `medium` for this model. The name for this always-on, effort-guided arrangement is adaptive thinking.